In December 2026, a team behind a code review bot is planning its next quarter. The bot's configuration pins `claude-opus-4-5-20251101`, and the tech lead asks whether that choice can stay in place until spring.

On the Claude API, it can't. Anthropic announced the deprecation of Claude Opus 4.5 on November 23, 2026, and scheduled its retirement on the Claude API for January 22, 2027. The announcement covers both `claude-opus-4-5-20251101` and `claude-opus-4-5`, so the team should search its code and configuration for each string.

Claude Opus 5.5 is the recommended migration target. The team can put the switch, along with a run of its review test cases, on the calendar ahead of January 22. If any deployment uses a platform other than the Claude API, the Model deprecations documentation shows which dates apply there.